**FAQ: authentication, cloud platforms and organization access in the Anthropic Ruby SDK**

**When did the client gain sign-in options such as federation and OAuth?**
Version 1.37.0 (2026-05-04) introduced Workload Identity Federation, interactive OAuth and auth profiles. It also supported setting headers via environment.

**Can an OIDC (OpenID Connect) federation token exchange target a particular workspace?**
Yes. That option was added a day later, in 1.38.0 (2026-05-05).

**Which releases matter for AWS?**
AWS SSO (single sign-on) config resolution was added in 1.39.0 (2026-05-06). The AWS client for Claude Platform on AWS followed in 1.40.0 (2026-05-11).

**Is the EU region on Vertex supported?**
It was added in 1.33.0 (2026-04-10).

**What about credentials for Claude Managed Agents?**
Vault validation came in 1.39.0, the same release as AWS SSO config resolution, together with multiagents, outcomes and webhooks. Environment variable credentials came in 1.48.0 (2026-06-09), alongside Managed Agents deployments. They are a Managed Agents feature, separate from the environment-based headers of 1.37.0.

**From which version can Ruby code call the Organization API?**
Support for Organization API endpoints was added in 1.66.0 (2026-08-26), and 1.75.0 (2026-09-30) reported them as generally available. Version 1.66.0 also contained the beta `updates` thinking display mode and discriminator enums for discriminated union modules.